The CEO asks her deal counsel a blunt question: what is holding up the closing? Counsel also needs a board approval drafted, and knows that third-party consents and subsidiaries in several places will need tracking afterward.

Four commands in the corporate-legal plugin of Anthropic's Claude for Legal match those needs:

```
/corporate-legal:closing-checklist
/corporate-legal:written-consent
/corporate-legal:integration-management
/corporate-legal:entity-compliance
```

`closing-checklist` shows what is blocking close, together with the critical path, which answers the CEO. `written-consent` drafts a board or committee consent in house format. Once the deal has closed, `integration-management` serves as a post-closing integration tracker with consent tracking. `entity-compliance` tracks entity compliance across jurisdictions. Counsel still reviews each output, since Claude for Legal produces drafts for attorney review rather than legal advice.